# Self-check: true or false on publishing Sign in with Claude apps

These statements concern OAuth apps created in the Claude Console for Sign in with Claude, currently a beta service. Test users are the up to 10 people listed on an app's **Settings** tab.

**1. "Redirect URIs can wait until after launch at no cost."**
False. Register them all, and finalize the homepage's hostname, before publishing. Later changes can start a review and limit sign-in, and a URI added afterward must be on a proven domain unless the domain rules exempt it, as they do for `127.0.0.1`.

**2. "Moving a public live app's homepage from `example.com` to `app.example.com` is harmless if I undo it."**
False. A subdomain is a hostname change, so only test users can sign in until Anthropic approves. Undoing the edit doesn't restore access.

**3. "Testing has to pause while the app is In review."**
False. Test users keep their access after submission.

**4. "A rejected app needs support's help to be reviewed again."**
True. With **Not approved**, sign-in stays limited to test users, and you contact Anthropic support to request another review. The decision is usually emailed to whoever published the app.

**5. "An organization-only app can always switch straight to Any Claude user."**
False. Under **Who can link**, that option exists only when Anthropic has approved the app, and the homepage must be on a proven domain. An unapproved app gets **Test users only**: add up to 10 members before saving, and then publish. Other members can be shut out until approval.